On May 6, 2026, Anthropic staff and guest speakers gave talks in San Francisco, CA, on subjects such as what was new in Claude Code, memory and dreaming for self-learning agents, and getting to production faster with Claude Managed Agents. That date and city belong to Anthropic's event called Code with Claude San Francisco, whose web page is claude.com/code-with-claude/san-francisco.